During a network outage, the server that vets Claude requests at Gabriel's engineering firm was unreachable, and staff found their requests blocked. In an earlier outage everything had gone through. Gabriel is writing the incident review and has to explain the difference.

The vetting runs through Inference hooks, which sends prompts and responses to an organization's endpoint for a verdict. The Compliance API records creations and updates of that configuration as `inference_hooks_config_updated` activities.

```http
GET /v1/compliance/activities?activity_types[]=inference_hooks_config_updated
```

The field to read is `fail_mode`, which states what happens when the Inference hooks endpoint cannot be reached. With `fail_open`, requests are allowed. With `fail_closed`, they are blocked. A record between the two outages that moves from `fail_open` to `fail_closed` would account for what the staff saw.